**Q: Two failures from my Claude Tag channel removals: one `400` with `slack_channel_enabled`, one `503`. Same fix for both?**

Different fixes, though neither request removed anything. In the Claude Tag API (beta, Claude Enterprise only), `slack_channel_enabled` means that Claude is still on in that channel, whether through the channel's own setting or one it inherits. Turn Claude off on the channel itself, not on its workspace, and then repeat the removal. The `503` says nothing about whether Claude is on: the API couldn't read the settings it needs to make that check. Just send that request again.